**Q: Async tools: when did they land in the `ant` CLI, and which names do I look for? I use Managed Agents as well.**

They landed in version 2.18.0 of Anthropic's `ant` CLI, released on 2026-12-09. Three names came with async tools: `status` on tool results, the `wait_20261101` tool, and `capabilities.async_tools`. Claude Managed Agents gained two things in the same release: `async_tools` on both sessions and deployments, and `permission_policy` on custom tools, which is the field for custom tool policies. Keep the similar names apart: `capabilities.async_tools` sits under capabilities, while the Managed Agents `async_tools` belongs to sessions and deployments.